A youth soccer club's media volunteer has dozens of short match clips and wants them grouped by age division, with a way to check each group and take it out when finished. In the OpusClip plugin for Claude, such a group of clips is called a collection, and five tools deal with collections:

```
opusclip_create_collection
opusclip_list_collections
opusclip_list_clips_in_collection
opusclip_add_clip_to_collection
opusclip_export_collection
```

Read by name, they follow his plan. `opusclip_create_collection` corresponds to starting a group for the under-12 team, and `opusclip_add_clip_to_collection` to putting a clip in it. `opusclip_list_collections` and `opusclip_list_clips_in_collection` correspond to seeing which groups exist and what one of them holds. `opusclip_export_collection` is the export step. Together they back OpusClip's stated feature of organizing clips into collections.